Each Go worker behind a bike-share operator's repair-report summarizer is started by a shell wrapper that saves a SPIRE identity token to disk. The developer wants that wrapper gone and the program asking for its own token.

With Workload Identity Federation, the Claude API accepts a JWT-SVID, the signed token that carries a workload's SPIFFE ID. The go-spiffe library fetches one from the SPIFFE Workload API, so spiffe-helper, which keeps the token in a file, isn't needed. Import `github.com/spiffe/go-spiffe/v2/workloadapi` and `github.com/spiffe/go-spiffe/v2/svid/jwtsvid`, open a source, and wrap the fetch in a token provider:

```go
ctx := context.Background()
source, err := workloadapi.NewJWTSource(ctx)
if err != nil {
	panic(err)
}
defer source.Close()

fetchJWTSVID := func(ctx context.Context) (string, error) {
	svid, err := source.FetchJWTSVID(ctx, jwtsvid.Params{Audience: "https://api.anthropic.com"})
	if err != nil {
		return "", err
	}
	return svid.Marshal(), nil
}
```

Hand `fetchJWTSVID` to the Anthropic Go SDK through `option.WithFederationTokenProvider`. The SDK calls the provider ahead of every token exchange, so the worker always presents an unexpired SVID.